The configuration of the legal-builder-hub plugin, from Anthropic's anthropics/claude-for-legal repository, is a plain text file stored at this path:

```
~/.claude/plugins/config/claude-for-legal/legal-builder-hub/CLAUDE.md
```

The user can read it and can edit it directly for a quick change. Nothing said during the plugin's cold-start interview is final, since any answer given there can be changed later.